**Q: For an audit, I want to line up policy decisions with sandbox traffic and the agent's transcript. What can openshell-policy join on, and how fine-grained is it?**

The join key is the Managed Agents session id. In the openshell-policy reference (anthropics/claude-quickstarts), `state/ledger.jsonl` records decisions, grants, promotions, shrinks and dispatches, along with proof results and policy digests. It joins to the OCSF records, which are the decisions OpenShell sandboxes log, and to session transcripts by that id. The id is carried in the sandbox labels, in `unmapped.managed_agents_session_id` on the OCSF records, and in the ledger. The session is the finest level available: joining Managed Agents events to OCSF records per tool call is not yet possible.